An audit script that only lists a Claude Tag Bundle's host rules (domain entries) needs less permission than one that edits them. Listing takes an Enterprise Admin API key with `read:claude_tag`, while making changes takes `write:claude_tag`. Either way, the key goes in `ANTHROPIC_API_KEY`, the Claude Tag API prerequisites must be met, and calls identify the Bundle by an ID beginning with `capp_`. Attach the Bundle to every channel or workspace where the rules should take effect. This beta API serves Claude Enterprise organizations only.